Each morning Grace, who runs a bookkeeping practice, finds her agent paused and has to work out whether it finished, needs her input or ran out of allowance. Claude Managed Agents reports this in the `stop_reason` on the `session.status_idle` event, where a session is one run of an agent:

- `end_turn` means done.
- `requires_action` means an answer is needed.
- `budget_reached` means the session hit its budget, which must be raised or removed to resume.

When the run was started with a rubric (a definition of done), the `span.outcome_evaluation_end` event carries a `result` and an `explanation`. The result is one of `satisfied`, `needs_revision`, `max_iterations_reached`, `failed` or `interrupted`.

Grace reads the stop reason to learn why the session went idle, then reads the outcome result and its explanation to learn how the work was evaluated.